Subagents, MCP servers, and custom skills are the three elements that accompany Claude and Google Cloud in a live build planned for Code w/ Claude 2026. The presenters list this combination as what they will use to take a feedback app from zero to deployed in thirty minutes. The session where these tools come together is "Building with Claude on Google Cloud".